The context meter in Jonas's coding agent suddenly dropped from nearly full to a few thousand tokens. His code simply reads the final item of the usage breakdown and treats its token counts as the size of the conversation.

The final item was a compaction record. In the beta Messages API (`POST /v1/messages`), `usage.iterations` holds one entry per iteration, and an entry of type `compaction` reports the token usage of the compaction operation itself, meaning the server-side request that summarizes the context being closed. It does not report how large that context was. A compaction that closes a context of about 200k tokens can show only a few thousand tokens.

Context window size should therefore never be derived from a `compaction` entry, even when it is last in the list. Jonas changes his meter to skip those entries and calculate from the last entry whose `type` is `message`.